A public aquarium tracks water chemistry with a Go service, and Claude, called through the Messages API, runs code that writes a weekly trend file. The developer has the file's id string in hand but stalls on the download call, which wants a third argument she has no values for.

In the Anthropic Go SDK, `client.Files.Download` takes a context, the file id and an `anthropic.FileDownloadParams{}` value. That struct can stay empty. The call hands back an `*http.Response` and an error, so the bytes come from the response's `Body`, which the program closes after reading.

```go
file, err := client.Files.Download(ctx, id, anthropic.FileDownloadParams{})
if err != nil {
    log.Fatal(err)
}
// file is an *http.Response; out is a file opened with os.Create
if _, err := io.Copy(out, file.Body); err != nil {
    log.Fatal(err)
}
file.Body.Close()
```